**Finding administrators' plugins on an older Claude Desktop release**

A Claude for Government user who doesn't see the administrators' plugins should check which Claude Desktop version is installed, because older releases need extra clicks on the page for plugins:

- Below 19.9903.0, the plugins appear after selecting **Discover**.
- Below 18.35363.0, they additionally require choosing the **Organization** tab there.
- Below 2.2553.0, nothing is labeled **Discover**, since that option carries the label **Browse**.

The conditions stack, so a release older than 2.2553.0 means opening **Browse** and then **Organization**.